To follow changes in an engagement's context and status after first reading them, a Contact Center app in the Zoom Client sets up event subscriptions. The Zoom plugin, a partner-built Claude plugin, names the events in its "Web Lifecycle and Event Model" reference: `onEngagementContextChange` for context and `onEngagementStatusChange` for status. Variable change events may be added too, but the reference treats that subscription as optional.